**Comparison: three ways to change what Claude Code shows**

Claude Code releases on May 27 and 28, 2026 added three tools for customizing the display. They act on different parts of the interface, so the choice follows from which part needs changing.

**The text of Claude's replies.** A hook is code that runs on a session event, and version 2.1.152 (May 27, 2026) introduced the event `MessageDisplay`. It let a hook transform assistant message text, or hide it, as the text was displayed.

**The name of the session.** Titles were handled by a different event. In the same release, `SessionStart` hooks became able to set the title through the output field `hookSpecificOutput.sessionTitle`. The ability covered two moments, startup and resume, so a hook could title a resumed session as well as a new one.

**The status line.** Its content comes from a command, and version 2.1.153 (May 28, 2026) began giving that command two environment variables, `COLUMNS` and `LINES`. Their purpose was to let scripts size their output to the terminal width. A script could, for instance, print a shorter form on a narrow terminal:

```bash
if [ "$COLUMNS" -lt 60 ]; then
  echo "$(basename "$PWD")"
else
  echo "$PWD"
fi
```

| Part to change | Mechanism | Introduced in |
|---|---|---|
| Assistant text on display | `MessageDisplay` hook event | 2.1.152 |
| Session title | `hookSpecificOutput.sessionTitle` from `SessionStart` | 2.1.152 |
| Status line size | `COLUMNS` and `LINES` | 2.1.153 |